While starting a TypeScript app that lets museum visitors ask Claude about exhibit catalogues, a developer copies an upload snippet from a colleague's old prototype. The snippet sets a header with the value `files-api-2025-04-14`, and the developer wonders whether new code still needs it.

It does not. That value was the beta header for the Files API, the Claude Platform feature that stores uploads for reference by `file_id`. The API is now out of beta, and the TypeScript SDK reaches it through `client.files` with no beta header at all. The one condition is the SDK version: `@anthropic-ai/sdk` must be 0.119.0 or later.

```typescript
const client = new Anthropic();

const uploaded = await client.files.upload({
  file: await toFile(fs.createReadStream("catalogue.pdf"), undefined, {
    type: "application/pdf",
  }),
});
```

The developer checks the installed version, upgrades if it is older than 0.119.0, and drops the header.